**Three failures that mean the OpenShell demo worked**

A new engineer ran the `openshell/` self-hosted sandbox demo from anthropics/claude-quickstarts, and the agent's report lists several errors. He is about to start fixing them.

He should leave them. The demo confines an NVIDIA OpenShell sandbox with `policy.yaml`, and the policy held if the report, read with `ant beta:sessions:events list`, shows:

- Writes to `/workspace` and `/tmp` succeed.
- `/etc/hi.txt` gets `Permission denied`.
- `example.com` gets `curl: (7) Failed to connect`.
- `/v1/models` gets a 403 with `"error":"policy_denied"`.

The three failures are the demo working, not bugs. OpenShell keeps its own record of the two network denials:

```sh
openshell logs "$sandbox" --source sandbox -n 500 | grep -E 'ALLOWED|DENIED' | grep -v SSH:
```

He looks up `$sandbox` as the demo's README describes.